**We export local sessions tagged `claude_in_chrome`. That covers the browser extension, doesn't it?**

**Answer:** It covers one of three kinds. Claude in Chrome, the extension for talking to Claude in a side panel, produces these conversations, and a Claude Enterprise organization can have more than one kind:

- **Local sessions** run on the user's machine, in the classic side panel or from a scheduled shortcut (a saved prompt that runs on a schedule). The Compliance API local session endpoints return them with `product_surface` `claude_in_chrome`.
- **Remote sessions** run in the side panel as Cowork sessions in the cloud. The remote session endpoints return them as `cowork_remote`.
- **Chats** run in the side panel in the unified Claude experience. The chat endpoints return them.

Export all three.